Claude Team and Enterprise plans differ in how they raise the question of a new member's personal Claude account. On a Team plan, accepting an invite brings up a prompt to choose what happens to it, and someone who doesn't pick right away sees a reminder banner for about seven days. An Enterprise plan shows no prompt on joining, so its members start the migration from Settings > Account > Close your personal account, which Team members can also use at any time.